The warehouse system that Lukas's agent depends on goes down for maintenance on Saturday. He wants to put his deployed agent setup on hold and bring it back on Sunday, without building it again from scratch. He looked for a `resume` call and found none.

Beta Managed Agents deployments in the Anthropic TypeScript SDK come with a matching pair of methods, `pause` and `unpause`. Each takes the deployment's ID as its first argument and sends a POST to its own subpath:

```ts
client.beta.deployments.pause(deploymentID, { ...params });
// POST /v1/deployments/{deployment_id}/pause

client.beta.deployments.unpause(deploymentID, { ...params });
// POST /v1/deployments/{deployment_id}/unpause
```

Both return a `BetaManagedAgentsDeployment`, the deployment object itself. Lukas calls `pause` before the maintenance window and `unpause` after it, passing the same `deploymentID` both times.